**Getting on-device outputs into a Claude request**

To send the typed results of Apple's on-device models on to Claude, a developer needs an Anthropic API key to sign in with and one addition to the project. With both in place, the typed outputs from the on-device pass go into a request to Claude. The addition is the Swift package that Anthropic announced on June 8, 2026 to give Apple's Foundation Models framework support for Claude.